To tell Claude how freely to spend tokens on a single Messages API request, pass an `output_config` object that contains an `effort` key. The full path of the setting is `output_config.effort`, and a request that leaves it out runs at whatever level the model uses by default. In the Python SDK, the setting is a dictionary passed to `client.messages.create`:

```python
client = anthropic.Anthropic()

response = client.messages.create(
    model="claude-opus-5-6",
    max_tokens=4096,
    messages=[{"role": "user", "content": "Compare two ways to cache database queries"}],
    output_config={"effort": "medium"},
)

for block in response.content:
    if block.type == "text":
        print(block.text)
```